Dana builds a news digest for her marketing team with Claude on Amazon Bedrock. Her extraction tool accepts any object, and her draft prompt says only "pull out the important details." Nothing in her setup names the fields that her spreadsheet expects.

This is the flexible `to_json` approach with its most important part missing. The `to_json` tool is generic, so its schema carries no field list, and the exact requirements have to be specified in the prompt. Dana should be very explicit there about the structure she wants:

```
When you call to_json, pass in the following structure:
{{
    "title": str # title of the article,
    "author": str # author of the article,
    "topics": List[str] # List of topics mentioned in the article
}}
```

The prompt now states each field's name, type and meaning, which the open schema leaves unstated.